**One EFS onboarding step needs a hand-written path**

Creating and retrieving user profiles have their own Anthropic SDK methods, but linking an Amazon Bedrock project to a profile for Enterprise Frontier Safeguards (EFS) does not. The developer supplies the path, the body and the `anthropic-beta` header directly, using a credential that belongs to an Organization Admin and the project ARN exactly as AWS returned it. In Python, the tool for this beta call is `client.post`:

```python
import os
import anthropic

client = anthropic.Anthropic()

profile_id = "uprof_011CZkZCu8hGbp5mYRQgUmz9"
project_arn = "arn:aws:bedrock:us-east-1:123456789012:project/proj_abc123def456"

link = client.post(
    f"/v1/user_profiles/{profile_id}/providers/aws/bedrock_workspaces",
    cast_to=object,
    body={
        "workspace_arn": project_arn,
        "application_token": os.environ["APPLICATION_TOKEN"],
    },
    options={
        "headers": {"anthropic-beta": "user-profiles-bedrock-workspaces-2026-10-21"},
    },
)
```